Lucía keeps a hand-typed list of tool definitions in her Python app for a school's scheduling office. Whenever a coworker changes the tools on their Model Context Protocol (MCP) server, her list goes stale and she retypes it.

She can ask the server instead. In a Python MCP client wrapper class, like the one in the Claude Academy course "Introduction to Model Context Protocol", listing tools takes one short method. It accesses the session, which is the MCP Python SDK's connection to the server, calls the session's built-in `list_tools()` method, and returns the `tools` field of the result:

```python
async def list_tools(self) -> list[types.Tool]:
    result = await self.session().list_tools()
    return result.tools
```

The method returns `result.tools`, a `list[types.Tool]`, rather than the whole result object. Lucía's application then has all the server's available tools ready to send to Claude.